Niteshift is a product listed in the Claude Marketplace under the label "Agent Cloud Platform", with the note that it is powered by Claude. In its own description, Niteshift is a cloud agent platform and a "cloud development stack built for every coding agent." Its stated audience is fast-moving AI-native teams, and its stated aim is to increase those teams' product velocity.